**Q: I'm running a long investigation in Claude Code and keep pasting updates to colleagues. Is there a better way to show them what it's finding?**

Have Claude Code publish its session output as an artifact. In Claude Code, an artifact is a live interactive page at a private URL. The page updates in place as your session continues, and you can share it.

An investigation timeline that fills in as Claude works suits your case. Other examples include a pull-request walkthrough with annotated diffs and a dashboard built from session data. Artifacts are available in Claude Code on every plan that includes Claude Code, and the artifacts documentation on Claude Code Docs explains how to create, update, and share them.